An events coordinator named Tomás has a trade conference to fill. He wants a LinkedIn campaign with a short video, a still picture of the venue, a promoted copy of the agenda, and a form that collects details from interested people. He would like help building all of it, but he wants nothing altered until he has agreed to it.

LinkedIn Ads by Markifact, a plugin in the Claude marketplace, covers each piece. According to its listing, the plugin works through Markifact's LinkedIn Ads MCP, the component that does the building. The listing says it builds campaigns, lead gen forms (forms for gathering leads), and image, video and document ads. The venue picture fits an image ad, the clip a video ad, and the agenda a document ad. On his wish to agree first, the listing says: "Every change waits for your approval."